**Briefing: Finding Your Way Around the Zoom Plugin's video-sdk/windows Skill**

*What it is.* The video-sdk/windows skill belongs to the partner-built Zoom plugin for Claude in Anthropic's knowledge-work-plugins GitHub repository. Its guidance is based on Zoom Video SDK for Windows v2.x.

*What to read first.* The skill calls its SDK Architecture Pattern document (concepts/sdk-architecture-pattern.md) "your key to unlocking the entire SDK" and says to read it first. That document sets out a three-step pattern: get a singleton, implement a delegate for event callbacks, then subscribe and use.

*How to reach a feature.* The Singleton Hierarchy document (concepts/singleton-hierarchy.md) is a navigation map five levels deep that shows the route to every feature. For operations, RUNBOOK.md holds a 5-minute preflight and debugging checklist.

*What helpers do.* Helper objects act on the local user's streams only. Calling `videoHelper->startVideo()` starts your own camera. Viewing anyone else means subscribing to that participant's Canvas or Pipe, and the skill refers readers to the Singleton Hierarchy document on this point.

*What Canvas and Pipe mean.* They are the SDK's two rendering paths:

- The Canvas API has the SDK render into the application's HWND, its window handle. The skill recommends this option.
- The Raw Data Pipe hands YUV frames to the application. The skill marks this option as advanced.

A separate document, concepts/canvas-vs-raw-data.md, covers the choice between the two paths.